After the network team tightens a firewall around the company's key service, a warehouse inventory assistant built on Claude Platform begins returning 400 errors. The developer inspects the encryption key, finds it enabled, and cannot see what is wrong with it.

The error code is `cmek_key_network_blocked`, which applies to workspaces that use customer-managed encryption keys (CMEK). It means the network access controls of the key management service, such as a KMS firewall or an IP allowlist, blocked the request. The key itself might be healthy, which explains why her inspection turned up nothing. The fix belongs in the network rules: allow Anthropic's published IP addresses in the key management service. If those addresses are already allowed and the configuration looks correct, she contacts Anthropic support.